**Questions and answers on planning and testing with Social Posts Skills - Automations.app**

*What is Social Posts Skills - Automations.app?*
It is a plugin that claude.com lists in the Claude marketplace. It contains 15 Agent Skills, described as platform-neutral, for organic social posts, which are posts published without paid placement.

*Does it only help with writing?*
No. Its listing names writing and format topics: post briefs, hooks, copy variants, carousel storyboards, short-video captions, threads, repurposing and community drafts. It also names calendars, accessibility, UGC rights (rights in user-generated content), analytics, experiments, link and CTA (call to action) review, and editorial approval.

*Which skill plans a publishing schedule?*
That is `social-content-calendar`. It is described as developing two things together, an editorial calendar for organic social content and an approval workflow. The calendar is meant to be realistic, and it rests on three inputs: themes, production capacity and known goals.

*Which skill sets up a test of content?*
The skill `social-editorial-experiment` does. The listing describes it this way: "Design a practical organic social content experiment with one controllable editorial variable, outcome contract and honest interpretation limits."

*How do those two skills differ?*
The calendar skill produces a plan and a route to approval, shaped by a team's themes, aims and how much it is able to produce. The experiment skill produces a test design that is built around a single editorial variable the team can control and that states how far the results can be interpreted.